**Typing compaction, banner and shutdown events in TypeScript (Claude Agent SDK)**

A TypeScript developer who wants to handle the event after compaction, a plain-text status banner, or notice that the host is exiting or Remote Control disconnected will not find those cases as subtypes of `SDKSystemMessage`. The Claude Agent SDK for TypeScript gives `"compact_boundary"`, `"informational"` and `"worker_shutting_down"` separate types. Each one is a distinct member of the `SDKMessage` union. The exception among system message subtypes is `"init"`, which stays under `SDKSystemMessage`.